**Manage > Manifest** in Microsoft Entra confirms whether the redirect URIs of the Claude for Government Microsoft 365 connector app were saved in the right place. All three (`http://localhost`, `ms-appx-web://Microsoft.AAD.BrokerPlugin/APPLICATION_CLIENT_ID`, and `msauth.com.anthropic.claudefordesktop://auth`) should be under `publicClient.redirectUris`, not `web.redirectUris`. The portal may show the `msauth` URI in a separate **iOS/macOS** section after saving, which is normal. An entry reading `msauth.com.anthropic.claudefordesktop.helper://auth` should be deleted, since Claude Desktop does not use it.